An event planner uses a weather tool that her colleague Ahmed wrote. On calm days it reports a failure, because Ahmed's code throws whenever the list of warnings comes back empty. She keeps asking him whether the tool is broken.

The TypeScript weather tutorial for the Model Context Protocol (MCP) shows the pattern Ahmed needs. Its `get_alerts` tool, which fetches weather alerts for a US state, treats having no alerts as a normal result:

```typescript
const text =
  alerts.length === 0
    ? `No active alerts for ${stateCode}.`
    : alerts.map(formatAlert).join("\n---\n");

return {
  content: [{ type: "text", text }],
  structuredContent: { alerts },
};
```

`stateCode` is the uppercased two-letter state code and `formatAlert` renders one alert as text. With nothing to report, the model reads a sentence such as "No active alerts for CA." in `content`, and applications get an empty `alerts` list in `structuredContent`. The tool throws only when the request to the weather service fails.